**State, PKCE and the request URI in Linked billing**

Three generated values carry a Linked billing approval (Claude Platform OAuth, beta) out to `auth.claude.com` and back.

The first two are made by your back end as soon as the customer clicks the link button: a `state` value and a PKCE code verifier. The verifier is a random secret that proves your back end started this approval. Both are stored on the back end, tied to the browser session and to the customer's record. In Python:

```python
import base64
import hashlib
import secrets

state = secrets.token_urlsafe(32)
code_verifier = secrets.token_urlsafe(64)
digest = hashlib.sha256(code_verifier.encode()).digest()
code_challenge = base64.urlsafe_b64encode(digest).rstrip(b"=").decode()
```

The code challenge is the verifier's SHA-256 digest in URL-safe base64, with the trailing `=` padding removed. It goes to `auth.claude.com` in the pushed authorization request, the back end's call that passes the approval's details, along with `state` and `code_challenge_method` set to `S256`.

The third value, `request_uri`, comes back in the response to that call. Your back end redirects the browser to `https://auth.claude.com/oauth/authorize` with `client_id` and `request_uri` as query parameters. A `request_uri` works once and expires after 10 minutes, so each click needs a new pushed authorization request.

These values belong to a three-step flow. Earlier, the back end created the customer's user profile once and stored its ID. On the approval page, the person signs in, selects the organization and approves. Afterward, `auth.claude.com` redirects back with a code. The back end checks `state` and `iss`, then exchanges the code for the connection ID and OAuth tokens, which it stores.